**A subagent variable that reached the SDK and `claude -p`**

Claude Code runs non-interactively in two ways covered by this change: through the SDK and with the `claude -p` command. On April 28, 2026, release 2.1.121 brought both of them support for an environment variable that had not worked in such sessions before. The variable, set to `1`, is `CLAUDE_CODE_FORK_SUBAGENT`.